Claude Sonnet 4.6, Claude Opus 4.6 and Claude Opus 4.5 support turning off thinking through the Messages API on these platforms: the Claude API, Amazon Bedrock (bedrock-runtime), Claude Platform on AWS, Claude Models on Google Cloud (Anthropic managed and Google managed), and Microsoft Foundry (hosted on Anthropic). Two platforms don't list them for the feature. One is Amazon Bedrock as distinct from bedrock-runtime, and the other is Microsoft Foundry (hosted on Azure).